Permissions that let an application sign and send its requests are not the same ones a running session needs. In the Claude Managed Agents beta on Amazon Bedrock, the session's IAM role calls for different permissions from the role behind the developer's request signatures. An administrator setting up either role should also know that the feature defines IAM actions of its own, which carry the `bedrock:` prefix.